**Workspace separation for platforms that offer zero data retention**

A company that builds a product on Claude can offer zero data retention (ZDR) on Covered Models to some of its own customers. The offer is open only to eligible platforms under terms agreed with Anthropic, and it comes with a structural requirement: the traffic of ZDR-eligible customers must travel through a separate workspace, which the platform sets up in the Claude Console. This arrangement belongs to Legacy ZDR. It does not apply to Enterprise Frontier Safeguards (EFS), whose setup is covered in the developer docs.

The platform divides its requests into three groups, each with its own workspace. All three workspaces can live in one organization.

- **Eligible customers** carries requests made for customers that the platform has confirmed are eligible for ZDR.
- **All other customers** carries Covered Model requests for every remaining customer, with 30-day data retention.
- **Internal** carries the company's own usage, such as development, testing, and evals.

The order of setup matters because of how the ZDR setting spreads. In an organization that has Legacy ZDR, a new workspace follows that setting. Once the platform accepts the Platform Zero Data Retention terms, the Covered Models named in those terms become usable in all of its ZDR workspaces, and the default workspace is one of them. A freshly created "All other customers" workspace is therefore a ZDR workspace until someone changes it. The platform must hold back Covered Model requests for customers who aren't eligible until that workspace has 30-day retention turned on.